**Network access needed to keep a Claude Code sign-in alive behind a gateway**

Pointing Claude Code at an organization's LLM gateway doesn't move sign-in renewal there. A user who signed in without an API key still needs a route to `platform.claude.com`, because Claude Code renews that sign-in on that host. If the network blocks it, either have the host permitted or, failing that, replace the sign-in by configuring a credential the gateway accepts. Claude Code signals the blocked host with this text: `This sign-in renews at https://platform.claude.com, even with ANTHROPIC_BASE_URL set. Allow it on your network`.